Suppose an observability endpoint starts answering with a `3xx` redirect, or all deliveries to it fail for 24 hours. In either case the Claude API turns off OpenTelemetry export to that destination. Spans for it are dropped from then on, with no backfill once someone enables the destination again. The Claude Console's **Delivery** column reports this state as **Disabled**.